Hana's travel-writing agent searches the web and opens pages, and she wants it to open links from search results while links found on already fetched pages stay off limits. She manages it as an `anthropic_beta_bedrock_agent`, the Anthropic Terraform provider's resource for a Managed Agents agent on Amazon Bedrock. The attribute she needs is `web_fetch.url_sources.server_tool_results`. It sets which of the `web_search` and `web_fetch` tools' results contribute URLs that `web_fetch` may fetch. The default is "all"; the alternatives are "none" or an `only` or `except` list, and each name in a list must be "web_search" or "web_fetch". Under `tools.agent_toolset_20260401.configs.web_fetch` she writes:

```terraform
url_sources = {
  server_tool_results = {
    only = { tools = [{ name = "web_search" }] }
  }
}
```

Custom tools are handled separately, by `client_tool_results`.